**Testing for the `auto mode server check` line**

`auto mode server check` is the log text that shows whether auto mode's server-side classifier review reaches sessions on Claude Code self-hosted runners (public beta, Team and Enterprise plans). It requires v2.1.341 or later on the runner and in the session. Start one runner, set up like your fleet, as the only runner in a test environment. At claude.ai/code, start a session there with **Auto** selected in the mode dropdown, and ask Claude to run a shell command that writes a file:

```bash
touch /tmp/auto-mode-check
```

Then search the runner's stdout or `--log-file` file for the text.